**Empty response from a Claude cache warm-up. How do I prove anything got cached?**

Read `usage.cache_creation_input_tokens`. A pre-warm request (a Messages API call with `max_tokens: 0`) always has empty `content`, so the evidence of a write is in `usage`. These fields come from an example `claude-opus-5-6` pre-warm response, where the breakpoint was the default `{"type": "ephemeral"}`:

```json
"usage": {
  "input_tokens": 8,
  "cache_creation_input_tokens": 5120,
  "cache_read_input_tokens": 0,
  "cache_creation": {
    "ephemeral_5m_input_tokens": 5120,
    "ephemeral_1h_input_tokens": 0
  }
}
```

The value 5120 confirms that this request wrote an entry. The `cache_creation` breakdown puts all 5120 tokens under the default 5-minute lifetime and none under the 1-hour lifetime. Nothing was read from the cache, and `input_tokens` is 8.